An engineer at a game studio split the studio's Claude plugins over three configurations of about 90 each, with no overlap, and all three apply to the same Slack channel. Every update succeeded, yet some plugins are missing in new sessions.

Those configurations are Claude Tag Bundles, and the cause is a per-session ceiling. A Claude Tag session loads at most 200 plugins across all of its Bundles, and once it reaches 200 it loads no more. Three lists of 90 total 270, so spreading plugins over Bundles doesn't get around the cap.

The fix is to trim the lists until their combined total is 200 or fewer. Update Bundle Plugins in the Claude Tag API (beta, Claude Enterprise organizations only) replaces a list, and sessions that start afterward use the new one. Get Bundle Plugins won't diagnose the problem, because it doesn't show whether a plugin loads.